A volunteer scheduling tool for a food bank gets a first-time Claude login whose email matches a coordinator's account. The token says nothing about whether the address is verified. Since the browser already has a live session for that coordinator, the developer is tempted to attach the login quietly.

Sign in with Claude, a Beta Service, calls for proof first. When the ID token's `sub` (its per-app user identifier) is new, an account has the same address, and the `email_verified` claim is absent, the user must log in to that account once to show that it's theirs. The existing browser session doesn't waive this step. If the user logs in to some other account instead, the tool doesn't link it.

A browser being logged in to an account is never enough reason on its own to store the `sub` on that account.